Operator nationality and security clearance are settled by joint agreement between the customer and AWS when Claude runs on AWS-managed infrastructure in a customer's data center. AWS handles deployment and operation, and after going live the installation links to the customer's existing AWS services, tools, and data pipelines. Anthropic describes these terms for Claude via AWS AI Factories.